**The write guard for Infor M3**

The write guard in the Claude for Manufacturing plugin, defined in `approval-gates.md`, applies to Infor M3 in the same way as it does to NetSuite. The plugin's ERP connector file, `shared/erp-connectors.md`, contains a record-by-record table of allowed M3 calls, such as `MMS200MI_SearchItem` and `PMS100MI_Get`. No skill calls any M3 transaction outside that table, and approval does not change this.